**Choosing between a Message Batch and ordinary Messages API calls**

The Message Batches API on Claude Platform (`POST /v1/messages/batches`) accepts many Messages API requests at once and processes them asynchronously. Answers come back later, and in exchange the work costs 50% of standard prices. The discount covers all token usage. Four questions settle whether a workload belongs in a batch.

*Can the answers wait?* Most batches complete within 1 hour, but the maximum is 24 hours. A nightly job that summarizes support tickets tolerates that delay. A chat window with a person waiting for a reply does not, so that traffic should stay on ordinary Messages API calls.

*Does the request rely on a feature that batches exclude?* Most Messages API features carry over, including vision, tools and prompt caching. The exceptions are specific. A batched request can't set `stream`, `speed`, `fallbacks` or `max_tokens: 0`. It also can't use async tools, meaning the wait tool or a `status` on a `tool_result`. A request that needs any of these has to be sent outside a batch.

*How large is the job?* One batch holds up to 100,000 requests or 256 MB. A job of 250,000 short prompts passes the request limit and needs at least three batches. A job with far fewer requests can still reach the size limit when each request is large, so check both numbers.

*What does the saving amount to?* A set of requests whose tokens would cost $200 at standard prices costs $100 when submitted as a batch.

When the work can wait up to a day, avoids the excluded settings and can be divided to fit the limits, the Message Batches API does it at half price.